For an Instagram carousel meant to teach something, whether as a tutorial, an explainer, a checklist or a tip post, the design should be practical and built on credible source material with clear examples. That is the task that the Claude marketplace plugin Instagram Posts Skills - Automations.app assigns, in its listing, to the skill called instagram-educational-post.